**The Daily folder**

The Daily folder is the working folder in the "Daily bookends" workflow for Claude Cowork. The user creates it and points Claude at it. Each morning briefing and evening wrap is written there in a file named `YYYY-MM-DD.md`, such as `2026-04-28.md`. Because the output lands in these dated files, the evening run reads what the morning run set out to do, and Monday's briefing can look back over last week.